**No secrets in `inferenceCredentialHelperArgs`**

`inferenceCredentialHelperArgs` lists the arguments that Claude Desktop on 3P passes to the credential helper, the executable that prints the inference token. It is not a place for secrets. The arguments show up in the diagnostic report, and other processes on the device can see them. A helper that needs a secret should fetch that secret itself.